A finance manager would like an AI assistant to record entries rather than only read them, but she wants to check its work before anything lands in the ledger, and to see afterwards what was done. For books kept in Rillet, the Rillet plugin in the Claude marketplace speaks to both wishes. It gives Claude read and write access, so Claude can take action directly in the books. The listing then describes the check: any entry that Claude creates "can route through Rillet for you to approve before it posts, with a full audit trail." Posting is the step that records an entry in the ledger. The wording is "can route", so the listing presents approval as an available path for Claude's entries, with the user as the approver.